Data from Claude requests made before a workspace's switch to customer-owned storage does not move. It stays in its original location until it expires. Only traffic sent once the new setup has taken effect gets the Zero Data Retention treatment of Enterprise Frontier Safeguards (EFS), the beta Anthropic offering that this setup enables.